Starting an MCP (Model Context Protocol) server from the Python MCP tutorial client depends on a launcher command, a path and a server that actually starts, and the error text shows which to examine. Checking the server path and running the server command by itself are the steps for the message `Connection closed`. Confirming that the launcher, `uv` for a Python server or `node` for a Node.js server, is available is the step for `FileNotFoundError`.